HIPAA eligibility covers `/v1/messages`, the endpoint of Claude's Messages API, which provides direct model prompting for custom agent loops and fine-grained control. Because of this status, an application that requires HIPAA readiness can be built on the Messages API. The HIPAA status is a plain "Eligible" without further details. It is separate from the endpoint's zero data retention status, which is also eligible but has restrictions for Covered Models.